**Q: Can Claude tell me whether customers can find my shop online? I haven't connected any tools yet.**

Yes, through the `seo-ai-visibility` skill in the Claude Small Business plugin. It checks how easily customers can find your business on search engines and on AI assistants, then gives you the fixes. No connectors (links to your other tools) are required, so it runs before you've hooked anything up. Shopify and Wix are optional connections. To start it, describe the job in plain English or type `/` and pick it from the list. The plugin is available on Pro, Max, Ultra, Team and Enterprise plans.